To read a user through Zoom Scheduler, an integration looks to one of two OAuth scopes, the unsuffixed `scheduler:read:user` or the suffixed `scheduler:read:user:admin`. Both are listed against the Scheduler endpoint named "Get user". The listing comes from the granular OAuth scopes reference (`skills/oauth/references/granular-scopes.md`) inside the partner-built Zoom plugin for Claude, which lives in the GitHub repository anthropics/knowledge-work-plugins.